**Surviving a restart after a Claude model handover**

A restart wipes the record of which fallback entry took over, since that record exists only in memory. Save its index and assign it to a fresh `BetaFallbackState`, the state object of the client-side refusal fallback middleware (beta). Python, TypeScript, PHP, and Ruby expose `index`, C# has `Index`, Java has `index()`, and Go offers `Index()` with `SetIndex()`. The value counts a place in your fallback list, and pairing the state with a shorter list produces an error.

```python
new_state = BetaFallbackState()
new_state.index = saved_index
```